**`client.messages.create(container=...)` in Python**

The `container` argument of `client.messages.create()` in the Claude API Python SDK selects an existing code execution container for the request. It goes at the top level of the call, beside `model` and `messages`, and takes the container ID from an earlier response, here `response1`. Containers expire 30 days after creation. A request that references an expired one returns an error and should be sent again without `container`.

```python
response2 = client.messages.create(
    container=response1.container.id,
    model="claude-opus-5-6",
    max_tokens=4096,
    messages=[{"role": "user", "content": "List the files you created earlier"}],
    tools=[{"type": "code_execution_20250825", "name": "code_execution"}],
)
```